**Where to remove an option the new version doesn't recognize**

A public library's interlibrary-loan agent won't start after an upgrade on Kubernetes. The log names one configuration option as unacceptable, and the developer isn't sure which file contains it or whether to try a different value.

For self-hosted Claude Managed Agents, a log line containing `has invalid keys` looks like this:

```text
'server' has invalid keys: {setting}
```

It means that the release being started has no setting by that name, so the fix is deletion and not a new value. On Kubernetes, open the server values file and look under `server.config`, which is where the settings are kept. Delete the setting that the message names, then run the same command that produced the error.